The `enforcement_status[]` filter selects Claude Platform user profiles by their enforcement state when you list them. To cover every profile with an open enforcement action, meaning a restriction or a ban from Anthropic, send it with both values:

```
enforcement_status[]=restricted
enforcement_status[]=banned
```

Absence from a later result has two possible explanations. The user profile either shows no open action now, or it was deleted.